**What order swaps a self-created environment key without workers dropping sessions? We poll self-hosted Claude Managed Agents from our own machines.**

Mint, move, then revoke:

1. Run `cma-server-admin mint-key` with the ID of the same environment to create the new key.
2. Set the new key as `ANTHROPIC_ENVIRONMENT_KEY` for every process that polls, and restart each process.
3. Run `cma-server-admin revoke-key` on the old key's ID once no worker uses it.

The risk lies in reaching step 3 too soon. A worker that still presents a revoked key gets a `401` error and gives up the session it was serving. The Helm charts don't renew keys that you created yourself, so do this before the key's 365 days run out. The CLI is at the top of the release archive.